**Resuming a poll after a long pause**

*Our Compliance API sync for remote sessions was switched off for six weeks. Can I set `updated_at.gte` back to when it stopped and catch up?*

That date is too old. When you poll `GET /v1/compliance/apps/sessions/remote` with `order_by=updated_at`, the first page requires `updated_at.gte` or `updated_at.gt` to fall inside the past 30 days. Six weeks is outside that window.

To recover, do one complete listing of your Claude Enterprise remote sessions in the default order, which sorts by `created_at`, and follow `next_page` until it's `null`. Then go back to activity polling. That listing counts as a run, complete once you've also fetched its transcripts, so set the next `updated_at.gte` about 2 hours before the time it started.